**I need to compare my fork against the road trip planner as it was before Anthropic moved it out of claude-cookbooks. Can I still get that code?**

It is still available in the repository's history. The last version of the road trip planner code that lived in anthropics/claude-cookbooks is at commit `a97b9a2`, under `managed_agents/roadtrip_planner`. The link with the full commit hash is:

https://github.com/anthropics/claude-cookbooks/tree/a97b9a2dc300635f0c26b5e05d0b54bbe0279ee5/managed_agents/roadtrip_planner

That commit holds the old version of this Claude Managed Agents example. The app now lives in anthropics/claude-quickstarts at `managed-agents/roadtrip-planner`, where setup, configuration and the directory name differ from the cookbook version.